A software architect wants a checklist of the pieces that a hosted agent app needs, so that she can review what gets generated for her.

Part 1 of Anthropic's Ship Your First Managed Agent workshop gives her one. After she types `get the agent online` into Claude Code, it fills in eight functions that make up the Claude Managed Agents app:

1. an environment
2. the uploaded log
3. a skill
4. the agent
5. a session
6. the event stream loop
7. the custom tool handlers
8. session delete

Once the check passes, she reloads the dashboard, clicks **+** to open a new session and asks, "What caused the checkout latency spike?" The tool calls that follow show those pieces working together.